**`BetaAPIKey`**

`BetaAPIKey` is the object returned by Retrieve API Key, the endpoint in Anthropic's Admin API that looks up a single API key by ID and requires an Admin API key. It describes the key without its secret value. In the example 200 response, the object's `type` is `"api_key"` and its `id` begins with the prefix `apikey_`:

```json
"id": "apikey_01BcDeFgHjKmNpQrStUvWxYz",
"type": "api_key"
```